A research lead, Jun, wants to retrace how a cloud-run Cowork task unfolded: what his teammate asked, what the assistant answered, and which tools were called along the way. He also wonders whether he will see the assistant's thinking or a picture that was part of the exchange.

In the Claude Compliance API this is a remote session, meaning a Cowork session that runs in an Anthropic-managed cloud environment. Its transcript is retrieved with:

```
GET /v1/compliance/apps/sessions/remote/{claude_remote_session_id}/messages
```

Jun fills in `{claude_remote_session_id}` for the session he cares about. The transcript holds user prompts, assistant responses, and tool calls with their results, which covers the steps he wants to follow. Thinking blocks and images are not included, so neither the thinking nor the picture will appear in what this endpoint returns.